Getting notified when an agent finishes is possible in Claude Managed Agents. The developer first defines an outcome, meaning a rubric for success that a separate grader holds the work to, and then leaves the agent to run. Notice of completion arrives through webhooks, whose support Anthropic noted on May 6, 2026, when outcomes reached public beta.